Running multiple assistant sessions side by side, continuing one of them with follow-ups, or resuming one that the user opened earlier in the Fred app are all open to Claude through the Fireflies connector. What makes this possible is background operation: the sessions belong to Fred, the Fireflies AI assistant, which does its work in the background.